An onboarding guide at a sailing-school booking startup says to click **Deploy** and accept the defaults. One engineer notices that this shortcut never asks whose infrastructure Claude will run on.

Claude in Microsoft Foundry has two hosting options, Hosted on Azure and Hosted on Anthropic, and the shortcut makes the choice itself. With **Default settings**, a model available in both options is automatically configured as Hosted on Azure. To decide explicitly in the new Foundry portal (the **New Foundry** toggle on), the guide should list these steps:

1. On the model card, select **Deploy**, then **Custom settings**.
2. Expand **Model version settings**.
3. Open the **Model version** dropdown and select the version labeled with the wanted hosting option.

The **Model version** setting is what determines hosting, so the label on each version is the thing to read.